Someone looking for Bypass permissions in the Claude mobile app won't be able to choose it, whether the Claude Code session is in the cloud or on their own machine. Three permission modes are common to both kinds of session: Accept edits, Plan, and Auto, with Auto subject to its availability conditions. A fourth, Manual, is offered only for sessions on your computer, reached through Remote Control. Cloud sessions, hosted on cloud infrastructure, have just the three shared modes.